**Q: I assumed every Claude Managed Agents session pays full price for the system prompt and tools at startup. Is there any sharing between sessions?**

There is. If another session of the same agent ran within the previous 5 minutes, a new session's first request on Claude Managed Agents reads the agent's shared system prompt and tools from the prompt cache. Anthropic priced its runs of Chartography, a chart-reading benchmark, on that basis, as a customer running the agent routinely is billed. Without a recent sibling session, a chart costs more: about $0.03 USD extra with Claude Opus 5 or Claude Opus 5.5, and about $0.12 USD extra with Claude Fable 5.1. Those increments are specific to that benchmark's agent.